The iOS environment variables reference belongs to the video-sdk skill of the Zoom plugin, a partner-built Claude plugin in Anthropic's knowledge-work-plugins GitHub repository. For a Zoom Video SDK integration on iOS, it marks three variables as required: `ZOOM_VIDEO_SDK_KEY`, `ZOOM_VIDEO_SDK_SECRET` and `VIDEO_SDK_TOKEN_ENDPOINT`. The secret carries an extra condition, since it is required on the server only. Two more variables, `VIDEO_SDK_SESSION_NAME` and `VIDEO_SDK_USER_NAME`, are marked "Runtime" instead of required. The file sits at this path:

```
partner-built/zoom-plugin/skills/video-sdk/ios/references/environment-variables.md
```